**`fromMode` on a host-injected peer `origin`**

`fromMode` belongs to a peer `origin` that the host injects in the Claude Agent SDK for TypeScript. Version 0.3.234 allowed such an origin to declare, in `fromMode`, the permission class of the session that sent a message. The declaration lets a same-class message be delivered to a recipient session that runs without asking. Declaring it is optional for the host.